Some organizations want to contribute to the advancement of AI technology by letting Anthropic learn from their coding work. Eligible ones can choose to share their Claude Code sessions so that Anthropic can improve its services with them, model training included. Taking part is voluntary, and the arrangement is called the Development Partner Program. One group is excluded: an account that has a zero data retention agreement with Anthropic cannot participate.